**Can I rerun the original CA commands unchanged to renew the egress gateway certificate, maybe during working hours? Self-hosted Claude Managed Agents, Kubernetes.**

Neither unchanged nor while agents are busy. The certificate lasts 825 days, and you renew it while no session runs. Repeat the entire "Create the certificate authority and the gateway key" step, which generates both again, so the `egress-ca.key` file you deleted isn't needed. The single edit is a suffix on each of the four `kubectl create` lines, `--dry-run=client -o yaml | kubectl apply -f -`. For example:

```bash
printf %s "$GATEWAY_KEY" | kubectl -n cma create secret generic cma-egress-gateway-key --from-file=gateway-key=/dev/stdin --dry-run=client -o yaml | kubectl apply -f -
```

Delete the new `egress-ca.key` too, because anyone holding it can impersonate any website to your sandboxes. Afterward, restart the servers and the gateway.